Back from a long weekend, the developer of a beekeeping-advice app opens the Claude Console and sees a one-word status beside the trace export, with no visible explanation. He starts drafting a message to the monitoring vendor to ask what went wrong.

The explanation is already on the OpenTelemetry settings page. Each destination, the OTLP endpoint that receives spans from the Claude API, has a state in the **Delivery** column, and hovering over the state reveals the detail.

* **Failing** appears when a delivery fails. Hover over it to read the last error.
* **Disabled** means the destination doesn't receive spans. Hover over it to see why. The API disables a destination when the endpoint sends a `3xx` redirect or when all deliveries fail for 24 hours.

The state can be up to a minute late.